The webinar "Voice and Intelligence: Building the Human Interface for Customer Experience", which features speakers from Anthropic and Vapi, opens its description on claude.com with an argument in three steps. First, scripted phone systems only handle what the script anticipated. Second, most callers want something that the script did not anticipate. Third, voice agents that reason can still handle those requests. These statements are the description's own claims, and they set up the conversation about real-time voice and frontier intelligence.